# The `client-letter` Skill in Claude for Law School Clinics

Law school clinics are programs where law students, supervised by clinical professors, give free legal services to people who can't afford representation. They send a steady stream of short letters: an appointment is Tuesday at 2pm, the client should bring a lease, an answer has been filed. Anthropic's GitHub repository anthropics/claude-for-legal contains a legal-clinic plugin, titled "Claude for Law School Clinics," whose `client-letter` skill produces this routine correspondence from templates so that students aren't typing the same letter every week.

The skill accepts one of three arguments, each naming a kind of letter: `appointment` for a confirmation, `doc-request` for a document request, and `update` for a brief "we filed it" note. Two invocations look like this:

```
/legal-clinic:client-letter appointment
```

```
/legal-clinic:client-letter doc-request
```

Once invoked, the skill directs Claude through a short sequence. Claude first loads the clinic's configuration file, `~/.claude/plugins/config/claude-for-legal/legal-clinic/CLAUDE.md`, which holds the plain-language standards, the supervision style and the clinic's contact information. It then matches the requested type to a template and runs a plain-language check. The result is output with an AI-assisted label and supervision routing.

The scope is deliberately narrow: routine correspondence only, and no substantive advice. Three kinds of content are kept out of template letters, namely substantive advice, bad news and case strategy. These belong to the `/status client` command or to a conversation, and for substantive advice the skill names the professor as the person to have that conversation with.